The operations lead at a real estate agency runs virtual property tours through the agency's website. One agent can't open a second tour, and tours assigned to a new hire fail outright. Both problems seem tied to the person leading the call.

The Zoom plugin for Claude, in Anthropic's knowledge-work-plugins repository, covers these as host errors in its error-code reference for the Zoom Meeting SDK for Web.

Code `3711` CANT_HOST_CONCURRENT means the host can't run multiple meetings, so the other meeting must be ended first. That matches the agent with two tours.

For the new hire, the code decides the next step. Code `3625` HOST_INACTIVE means the meeting host is inactive, and the solution is to contact the host to activate the account. Codes `3702` and `3709` are both HOST_NOT_FOUND, meaning the host does not exist or was not found, and both call for verifying the host account.